The mixed pattern for an `mcp_toolset` combines an allowlist with per-tool settings in the Claude Messages API's MCP connector (beta), which connects to remote Model Context Protocol servers. The `defer_loading` option, when `true`, keeps a tool's description from being sent to the model initially.

```json
{
  "type": "mcp_toolset",
  "mcp_server_name": "google-calendar-mcp",
  "default_config": {"enabled": false, "defer_loading": true},
  "configs": {
    "search_events": {"enabled": true, "defer_loading": false},
    "list_events": {"enabled": true}
  }
}
```

`search_events` is enabled with `defer_loading: false`. `list_events` is enabled and inherits `defer_loading: true` from `default_config`. All other tools on the server are disabled.